**Delivering finished work while Claude is waiting**

The tests have finished, and Claude's latest response called `wait`. With async tools in the Claude API (on a supporting model), a single `user` message closes the wait and delivers the output together:

```json
{
  "role": "user",
  "content": [
    { "type": "tool_result", "tool_use_id": "toolu_02", "content": "A result arrived." },
    {
      "type": "tool_result",
      "tool_use_id": "toolu_01",
      "content": "227 passed, 1 failed: test_login"
    }
  ]
}
```

The second block is a late result, the output of the earlier test call. The first block has no `"status": "running"`, and it must not have it, because it is the wait call's answer, which is always an ordinary `tool_result`.